The `data` array in a response from `GET /v1/compliance/organizations/{org_uuid}/users`, the Claude Compliance API's List organization users endpoint, holds the organization's current members as objects. Its order is by organization join date, ascending, so a member who joined earlier appears ahead of one who joined later.